After pulling a document-publishing tool from an agent, a developer at a publishing house drafts a note saying all access ended at that moment. A colleague asks whether that is accurate.

With workload authorization grants (beta), through which self-hosted Claude Managed Agents servers get OAuth tokens per agent, the stop procedure has three limits. Once the MCP server's entries and toolsets are removed from the agent and its subagents, new calls under the grant fail, but a call already running can still finish. Until every server has restarted, a held token works again if the entry comes back. The steps also stop the agent and not its author, who can still use other agents that the authorization server allows.

An accurate note would mention in-flight calls, record when the last server restarted, and say that other allowed agents remain usable.